**I opened the MCP Inspector's `oauth.json` expecting to copy out my access token, and it isn't there. Did my login fail to save?**

The token's absence from that file is by design. The MCP Inspector uses `~/.mcp-inspector/storage/oauth.json` only for non-secret OAuth state, such as discovery metadata, PKCE verifiers, the granted scope and public client ids.

Secrets go to the Inspector's secret store, which is the OS keychain when one is reachable. These include access and refresh tokens, client secrets and private keys, registration access tokens, IdP (identity provider) session tokens, and DPoP keys for sender-constrained tokens.

If you suspect tokens aren't being kept at all, check the `MCP_INSPECTOR_PERSIST_TOKENS` environment variable. It defaults to `all`, while `access` drops refresh tokens and `none` means re-authorizing on every run.